Fast mode on Claude Opus 5 is in research preview. The feature, which raises output tokens per second by up to 2.5x at premium pricing, is listed for this model on the Claude API, through both the Messages API and Managed Agents. To access it on Claude Opus 5, contact your account manager.